**Q: I run a platform built on Claude that serves lots of customers of my own. Is there a way for each API request to say which of my customers it's for?**

Yes, that is the job of the User Profiles API on the Claude platform. You register the end customers that your platform serves, and each one becomes a user profile. Once a customer is registered, a request can name who it's for. Registration happens through `POST /v1/user_profiles`, which gives you an ID to send on the requests you make for that customer. The same API also has endpoints to list, get, update and delete profiles, so you can manage the records after creating them.